**Setting up a Claude Tag weekly status routine**

A Claude Tag weekly status routine, the scheduled task that has Claude post a team's status digest, is created with one message. With Claude Tag in the team's channel and the tracker connected, someone sends the request once in that channel. Every week afterward, Claude posts a digest. It builds the digest from the channel's threads and from the tickets and pull requests that are linked in those threads.